`ZoomCCInterface.sharedInstance()` is the singleton from which the Zoom plugin's Contact Center iOS patterns obtain each service. It provides `chatService()`, `videoService()` and `scheduledCallbackService()`. Every service has its own delegate property, namely `chatDelegate`, `videoDelegate` and `scheduledCallbackDelegate` in the same order, and the examples set each one to `self`.

```swift
let chat = ZoomCCInterface.sharedInstance().chatService()
chat.chatDelegate = self

let video = ZoomCCInterface.sharedInstance().videoService()
video.videoDelegate = self

let scheduled = ZoomCCInterface.sharedInstance().scheduledCallbackService()
scheduled.scheduledCallbackDelegate = self
```